**The `version` field in `plugin.json` versus the git tag**

The `version` field in a Claude Code plugin's `plugin.json` is not what constraint checks read when that plugin is a tag-resolved dependency, meaning one selected by matching a version range against git tags. Those checks use the version in the tag. With a tag named `secrets-vault--v2.1.0`, the version checked is `2.1.0`, even when `plugin.json` at the tagged commit lags behind and still shows an older number. Dependencies with an `npm`, `archive`, or `command` source differ, because their checks read `plugin.json`.